**Change login** is an option in Claude Code's "This session belongs to another account" dialog, shown when your sign-in changed after the conversation started. It takes you back to the original sign-in: log in to the account and organization in the **Started as** row. Two other options keep your current sign-in, which then receives the conversation's history, including files Claude read. **Copy to … and continue** works in a copy of the conversation. **Continue, and don't ask again** keeps working in the original, and also lets your other sessions from the original sign-in share their history with no dialog.